A newsletter editing tool writes a line into its system prompt naming whichever Claude model answered last. A chat drops from Claude Fable 5.1 to an older model for one turn, nothing alarming appears, and the break shows up only after the chat returns.

The Claude API's prefix check compares the conversation before each `thinking` block, including `system` and tools, with what was recorded when the block was made. A re-rendered prompt or tool list that persists past the switch reaches Claude Fable 5.1 together with blocks made under the old text. The first Claude Fable 5.1 turn afterward reports `system_rerendered`, `tool_set_changed`, or `tool_schema_changed`. A fallback banner that stays in `system` does the same.

On a downgrade, the older model's turn in between reports only the model drop, which hides the edit. Deliver the changing line as an appended `role: "system"` message on models that accept one.